Anthropic's article "How to scale agentic coding across your engineering organization" recommends adding review of the project's CLAUDE.md file to the developer onboarding checklist. CLAUDE.md documents repository conventions, environment setup and project-specific behaviors. The aim is for new team members to understand both the codebase and how to use Claude Code within it. Where patterns differ significantly across branches, the article suggests maintaining branch-specific CLAUDE.md content that reflects each context.